**Q: Our feed has an event ending in `restrictions_deferred` for Claude Code and Cowork. I take it the HIPAA setup is just delayed and will kick in automatically?**

That isn't what it records. In the Compliance API activity feed (`GET /v1/compliance/activities`), `org_hipaa_claude_code_cowork_restrictions_deferred` means the HIPAA configuration for Claude Code (local mode) and Cowork (local mode) was left off for your organization when that configuration launched. It stays off until it is applied.

The event that shows it being applied is `org_hipaa_claude_code_cowork_restrictions_enabled`. Both types concern the local modes of Claude Code and Cowork. To see the history, request the pair:

```http
GET /v1/compliance/activities?activity_types[]=org_hipaa_claude_code_cowork_restrictions_deferred&activity_types[]=org_hipaa_claude_code_cowork_restrictions_enabled
```